Before starting a session in Claude Managed Agents, a developer needs an agent ID to point it at. Sessions identify their agent by reference to an object that was created earlier, so there is nothing to reference until that object has been made. The order is fixed: create the agent first, then start the session. The call that comes first in every Managed Agents flow is `POST /v1/agents`.